While filling in the bucket name for a new setup, a developer at a ski-wax and outdoor-gear shop pastes the name of a bucket the company already has. It was made for the safety data of an older chatbot that runs on Amazon Bedrock, and the new sizing assistant needs somewhere to keep its own.

She should pick a different bucket. The new setup is customer-owned storage for Enterprise Frontier Safeguards (EFS, in beta), which keeps a Claude workspace's Sealed Safety Data in her own AWS account. A bucket used that way shouldn't also serve Enterprise Frontier Safeguards on Amazon Bedrock.

The CloudFormation or Terraform setup file from the Claude Console creates a fresh bucket along with its KMS key and IAM roles. When the file creates the bucket, she mustn't reuse the name of a bucket she already owns.